A developer speeding up a support ticket classifier on the Claude API crosses a smaller model off his list before testing, on a hunch that accuracy would slip. His standard for quality is "about as good as now", with no figure attached.

A measured latency search, which weighs many changes on an eval, handles both points in its second decision rule. The quality bar, either the one the user chose or the default, is written down with its number and with a test. One example test is that the lower end of the interval over tasks sits at or above the bar. The bar governs which changes are kept and never which are tested. The smaller model therefore gets measured, and its results against the written test determine whether it stays.